**Adding a new service to SPIRE-based Claude API access**

When another service needs to call the Claude API using Workload Identity Federation and SPIRE, two sides have to describe it consistently. SPIRE must recognize the running workload by its runtime selectors (for a Kubernetes pod, typically namespace and service account) and map them to an identity URI such as `spiffe://prod.example.com/ns/inference/sa/worker`. Anthropic's federation rule takes that URI, the SPIFFE ID, in its `subject_prefix`. The SPIRE object holding the selector-to-ID mapping is the registration entry, and every workload that calls the API must have one.